Editing the machine's hosts file is how a developer on a karaoke-lyrics app has been redirecting Claude API calls to a traffic-recording relay. The edit affects every program on the laptop, and twice he forgot to undo it.

The Anthropic CLI (`ant`) has a global flag for this: `--base-url` overrides the API host that a command calls. He can give it to any subcommand and leave the hosts file alone:

```sh
ant messages create --base-url https://relay.example.com \
  --model claude-opus-5-6 --max-tokens 1024 \
  --message '{role: user, content: "Hello"}'
```

The environment variable `ANTHROPIC_BASE_URL` is the other way to override the host. It comes with a version detail: from `ant` 2.17.0, a request made with `--profile <name>` ignores that variable.